A team building a research assistant for patent searches runs it on Claude Platform on AWS. The lead has written tight IAM policies for API calls and wonders whether a teammate could sidestep them by clicking around the web dashboard to manage uploads or agent sessions.

For those pages, IAM still applies. Many Claude Console pages read and write through the AWS gateway, where IAM actions for Claude Platform on AWS govern access. They are **Files**, **Skills**, **Batches**, **Sessions**, **Environments**, **Credential vaults**, **Memory stores**, **Webhooks**, and the **Encryption keys** section.

Two more use the gateway with an exception each. **Workspaces** does so apart from spend limits. **Agents** does so apart from the **Observability** tab, where an agent's session analytics appear. The lead controls the gateway-backed pages by editing the teammate's IAM policies, and treats those two exceptions as bypassing IAM action checks.